A script that lists a session's files the moment the session turns idle may miss the report the agent just produced. In Claude Managed Agents (beta) this lag is expected: output can take a few seconds beyond idle to surface in the Files API list for that session. The remedy is a short delay and a second listing, and once the file is listed it has fully uploaded. This applies to files written under `/mnt/session/outputs/`.